To show how a whole contract has changed over time, a report can move from history to present state to open problems. One template does this in three parts: "What changed — chronological" gives each amendment its own entry, a "Net current state" table comes next, and "Watch items" follows the table. Above them sit the base agreement date, the number of amendments with their first and last dates, and the last-amended date. This is the Mode 1 (summary) output format of amendment-history, a skill in Anthropic's claude-for-legal commercial-legal plugin.